Mutiny, a startup that generates branded sales assets, began integrating large language models in 2022. Those first implementations were constrained. The AI could pull styling from a website, write text variations for different target companies and carry out basic research. Each of these tasks needed well-defined guardrails, however, and Mutiny had no way to combine them in new ways.